Checking an agent's first few memos against a lawyer's own reading of the same tracker tickets is one condition Anthropic sets before a launch-triage agent can be trusted, and the reviewer it names is the product counsel. The remaining conditions are to connect the agent to the team's tracker, supply the risk calibration it uses to classify launches, decide how often it scans, and run an evaluation. Anthropic lists this work because what it ships is not production-ready. The agent in question is Launch Radar, a managed-agent template in the claude-for-legal GitHub repository.